A medical student who plans to specialize in heart disease also enjoys programming contests, and he wonders whether any cardiologist has won one using an AI coding tool. Michał Nedoszytko, MD, PhD, is such a person. He is a cardiologist at Cliniques de l'Europe and a Claude Code Hackathon winner. Anthropic lists him as a featured speaker in its webinar "Claude Code for Healthcare: How Physicians Build with AI," where he appears as one of the healthcare professionals using Claude Code and Claude Cowork to build clinical applications without extensive coding backgrounds. The student can hear from Nedoszytko by watching the webinar, which is offered on demand and also features emergency medicine physician Graham Walker and Anthropic's Daisy Hollman.